**Exercise: unchanged code, changed meaning on the Claude Platform**

Each scenario describes logic that was written before late December 2026. Name the assumption that no longer holds, then read the answer.

**Scenario A.** A team changes its model from Claude Sonnet 5.5 to `claude-sonnet-5-6` and has never set an effort level.

*Answer.* The team assumed a default of `high`, which was the Claude Sonnet 5.5 default. Claude Sonnet 5.6 launched on December 21, 2026, with `medium` as its default and with thinking always on. A team that relies on `high` should test several levels and set one explicitly. Any code path that turns thinking off can break on Claude Sonnet 5.6.

**Scenario B.** After each Git push, a script uses the Plugins API to find the newest version of an organization-owned plugin and announces it to members as live.

*Answer.* The script equates the newest version with the served version, meaning the one that members have. As of December 18, 2026, a Git-synced update can wait for its content scan while members keep their current version. The rollout was gradual, so an organization that hasn't seen the behavior yet should still update the script.

**Scenario C.** A Claude Enterprise cost report filters on `cowork` and `chat_cowork_unified` and is expected to include Claude Science plugin use.

*Answer.* On December 18, 2026, some of that use began counting under `science` in place of `chat`, `cowork`, or `chat_cowork_unified`. This applied to the Usage and Cost Analytics API and to the usage and cost reports of the Claude Enterprise Analytics API. Add `science` to the filter and keep the old values, because earlier usage stayed where it was. The `science` value also brings in the Claude Science app.